**Avoiding a sign-in failure with split metadata**

Sign-in to a connector for a Claude Enterprise MCP tunnel can fail when the MCP server doesn't advertise the tunnel route of its OAuth authorization server. The case arises when that authorization server is internal or blocks Anthropic with a source-IP allowlist, and it has a route on the tunnel along with split metadata. Look for the route's hostname in the MCP server's `/.well-known/oauth-protected-resource` document, and add it when it's missing. The place where it belongs is `authorization_servers`.